An oversight committee member reads a protocol that schedules a mid-trial look at the data but never says what that look does to the final result or how often outcomes are watched. Section 9.4.6, Planned Interim Analyses, of the FDA clinical protocol template lists what she can request. The template is an asset of the clinical-trial-protocol skill in Anthropic's anthropics/healthcare repository.

The protocol should state how endpoints will be monitored, the frequency of monitoring, and the specific definitions of the proposed halting guidelines. If an interim analysis is being done, it should discuss the impact on the final efficacy analyses, particularly on Type I error. Section 9.4.6 should also be consistent with Section 7, Study Intervention Discontinuation and Participant Discontinuation/Withdrawal, so she compares the halting definitions against Section 7.